A property-management site lets tenants report maintenance problems through an AI assistant. The Ruby controller defines the assistant from scratch on every web request, and the developer notices that identical definitions keep piling up.

In Claude Managed Agents, an agent is a persistent object that holds the model, system prompt and tools. It is created once and referenced by ID afterwards. The fix is to move `client.beta.agents.create` into setup, store the agent ID that it returns, and pass that ID to every later `client.beta.sessions.create` call:

```ruby
# request path: both IDs were stored during setup
session = client.beta.sessions.create(
  agent: stored_agent_id,
  environment_id: stored_environment_id
)
```

Each tenant report now starts a session against the one existing agent. In production with the Anthropic Ruby SDK, `agents.create` belongs in setup and should not be called in the request path.